**Q: I found `skill/templates/tool_spec.md` in Anthropic's single-agent-loop-kit repo. What is it for?**

It is a template for specifying one tool, and you fill it in before writing that tool's code. The single-agent-loop-kit is a starter kit on GitHub for moving a multi-agent system (a router or orchestrator in front of specialist subagents) toward one agent loop that loads skills and tools on demand. The kit is a reference implementation that is not maintained and does not accept contributions.

The template opens with a placeholder for the tool's name:

```markdown
# Tool: `verb_noun`
```

Directly below that heading comes the instruction "Fill this in before writing the code." The fields that follow cover the tool's purpose, description, inputs, wrapped APIs, preconditions, return value, whether it changes something, and what it replaces.